A landscaping contractor has a client who has always paid promptly and is now late. His first draft sounds like a complaint, and he worries it will sour a good relationship. The gentle-reminder example in the invoice-chase skill, part of Anthropic's Small Business plugin, explains how a reminder to such a customer should open. It works, the example says, because it starts from the assumption of an oversight, not an accusation, and because it gives the customer an easy out. The sample email does this with the line "I know things get busy — if it's already on its way, please disregard!" The contractor can rewrite his opening to note that he hasn't seen the payment yet, then add that the client may disregard the note if the money is already coming.